A new analyst joins Nadia's team on Monday, and Nadia, who administers the company's Claude Enterprise organization, wants that person held to $500 a month with one command from her terminal.

Set Spend Limit in the Claude API's beta organization reference does it. Claude Enterprise organizations set `user` limits, which apply to a single member:

```bash
curl https://api.anthropic.com/v1/organizations/spend_limits \
    -H 'Content-Type: application/json' \
    -H 'anthropic-version: 2026-10-21' \
    -H "Authorization: Bearer $ANTHROPIC_API_KEY" \
    -d '{
          "amount": "50000",
          "scope": {
            "type": "user",
            "user_id": "user_01WxYzAbCdEfGhJkMnPqRsTu"
          },
          "period": "monthly"
        }'
```

This is a POST to `/v1/organizations/spend_limits`. The amount is in cents for USD, so `"50000"` equals $500.00. Nadia replaces `user_id` with the analyst's tagged ID. If that member already has a monthly limit, the command overwrites it in place.